**Grepping Anthropic's Rust SDK for "tool runner" finds nothing. Am I missing an import?**

No import will help, because the Rust SDK has no tool runner. The tool runner is a beta helper that runs tools when Claude calls them, drives the request/response cycle, and keeps conversation state. It ships in the Python, TypeScript, C#, Go, Java, PHP, and Ruby SDKs.

A Rust application uses the manual loop for tool use. Your own code handles each tool call that Claude makes, sends back the tool results, and manages the conversation between requests. The manual loop is also the approach to use in any language when you need human-in-the-loop approval, custom logging, or conditional execution.